A photo archive's agent asks permission to run a command that renames files. The archivist sees the request, glances at the working folder, goes to lunch, and approves an hour later on the strength of that earlier glance.

That habit is risky in a Claude Managed Agents (beta) session with async tools, where the agent keeps working while its tool calls run. A call that waits on the client doesn't stop the agent's other work. For a `bash` call that needs confirmation, the shell's state can change during the wait, so the shell at approval time may differ from the shell when the call was made.

The approval screen should say so. The client reviews a call whose `evaluated_permission` is `ask`, keeps reading the stream, and sends a `user.tool_confirmation` event with the decision, without assuming that the shell stood still.